The unmodified-binary condition is one of Anthropic's requirements for customers that preinstall or run Claude Code in their own products or services, and it applies unless mutually agreed otherwise. Claude Code must be installed and run as Anthropic publishes it. The customer may not remove, disable, or restrict any authentication method built into Claude Code, and that includes the methods for signing in with a Claude account or with the user's own API key.